**Our company buys everything through Microsoft Foundry. Did Claude Opus 5.5 land there, and would we get fast mode with it?**

The model did. When Claude Opus 5.5 (`claude-opus-5-5`) launched on September 22, 2026, it was available in five places:

- the Claude API
- Claude in Amazon Bedrock
- Claude Platform on AWS
- Claude Models on Google Cloud (Google managed)
- Claude in Microsoft Foundry

Fast mode is a separate matter. It became available for Claude Opus 5.5 that same day as a research preview, and the announcement named the Claude API as the platform for it. To try fast mode with this model, the Claude API is the place to send those requests.